# Why Law School Clinics Need a Semester Handoff

A law school clinic is a setting where law students, supervised by clinical professors, give free legal services to people who cannot afford representation. Its staffing has an unusual property: every semester the clinic loses its entire student workforce and has to rebuild it. Anthropic's legal-clinic plugin, titled Claude for Law School Clinics and published in the GitHub repository anthropics/claude-for-legal, addresses this turnover with a skill called `/semester-handoff`.

At the end of a semester the skill produces two kinds of document. The first is a transition memo for each active case. The second is a summary of the whole cohort's handoff. Together they let the departing group of students pass its work cleanly to the group arriving next.

The skill gives its own reasoning for existing. Without handoff memos, it says, "case knowledge walks out the door with the student." The replacement starts from the case file and the intake summary, which the skill describes as never enough. By its account, two weeks are then wasted re-learning the case before the new student can do anything useful. The client bears part of that cost and experiences it as a regression: calls go unanswered while the new student catches up, and questions the client has already answered are asked again.

Turnover has two halves, and the plugin assigns a skill to each. `/ramp` onboards the new cohort. `/semester-handoff` is described as its mirror: it offboards the departing cohort by writing memos that capture what the next student needs to know about every active case.